**A lunch break versus a month away**

An analyst who leaves a Claude API session for an hour can pick up the same sandbox afterward, while one who returns five weeks after it was created cannot. This applies to programmatic tool calling (`code_execution_20260120` or later), in which Claude's scripts call your tools. Going idle for roughly 5 minutes leads to a checkpoint, and sending the container ID brings the sandbox back. Expiry arrives 30 days after creation. These rules are the code execution tool's container lifecycle, which programmatic tool calling shares.